A Claude Managed Agents run has a built-in stop condition: `max_iterations` on its Outcome (the definition of done), which defaults to 3. Rules of conduct like "never present guesses as facts" or "never contact anyone" are cheap to add as lines in `system`, so they are written right away. These two defaults, applied without discussion, are how Anthropic's launch-your-agent skill handles its sixth interview question, "What must it never do?" The skill has no spend-limit step, and Claude notes only once that a run costs cents.